**Every `$.state` value needs a declaration**

`$.state` values in a Claude Code mod must each be listed in the mod's type declaration file, the TypeScript file named by the manifest's `types` field. A value that the code uses but the file omits makes `claude plugin validate` fail. For a plugin named `hello-tabs` with an undeclared `count`, the error reads `hello-tabs.count is not declared`. This entry declares it:

```typescript
declare module 'claude-code' {
  interface PluginState {
    'hello-tabs': {
      count: number
    }
  }
}
```